**Decision Guide: Choosing a Skill in Mailchimp Skills – Automations.app**

The Claude marketplace plugin Mailchimp Skills – Automations.app divides Mailchimp work among separate skills. This guide matches four common tasks to the skill that the plugin's listing describes for each.

**Do you need to write one email?** Choose `mailchimp-campaign-drafts` for a newsletter, a launch or a promotional email. It produces a subject line, preview text, a body and a send-ready review checklist. The skill stops at the draft and does not send.

**Do you need messages that follow a contact's lifecycle?** That is the job of `mailchimp-automation-flows`, which plans Mailchimp Marketing Automation Flows for welcome, onboarding, re-engagement and lifecycle messages. Its plans set out clear timing, branches and exit rules.

**Do you want to compare versions of an email?** Turn to `mailchimp-ab-testing`. It designs either an A/B experiment or a multivariate one, meaning a test in which several elements vary. It also interprets the result, and it is meant to do so without overreacting to noisy opens or small samples.

**Is the problem how contacts are organized?** Select `mailchimp-audience-architecture` when building a new setup or consolidating an existing one. It designs audiences, tags, groups and merge fields. One condition narrows the choice: the skill is intended for durable contact organization, so a one-off target list is not the case it is meant for.